**Credentials that exist only in one terminal**

Jonas, a freelance developer, has his API key available in the terminal window he is using for a client project. He tries to get back to an earlier Claude Code session, and this comes up:

```
Run claude --resume <id> — the background service lacks this terminal's key or token
```

The background service is the part of Claude Code behind background sessions, and here it does not have the key or token that his current terminal has. The message states what to do instead: resume the session with the `--resume` flag, using the session's ID in place of `<id>`.

```bash
claude --resume <id>
```

Jonas copies the command from the message and runs it to continue the session.